A backend engineer at a ticketing platform is chasing a failed purchase. His server-side monitoring shows an error on the API, but he can't tell what the customer did in the browser just before it. He needs both halves of the story to find the cause.

The listing for the LogRocket plugin for Claude Code says that LogRocket data can be combined with backend observability tools for comprehensive end-to-end debugging. The plugin supplies the user-facing half: he can ask Claude to find the customer's session with `find_sessions`, filtering by user and timeframe, and examine it with `watch_sessions`. He then sets what the session shows beside what his backend observability tools recorded for the same moment.